"March 14" is how a skill writes a date in a sentence for a US owner, while owners in most of the world read "14 March." Filenames are the exception to this localisation, since they always carry the ISO pattern `YYYY-MM-DD` wherever the business is. Anthropic's Small Business plugin draws this line between prose and filenames in its currency and locale rule, stored at `small-business/shared/currency-and-locale.md`.